**Claude Slides**

Claude Slides creates presentations. You can edit a Claude Slides deck and present it within Claude, or export it to PowerPoint or PDF. It is one of the shareable formats you can request in the unified Claude experience, where chat and Claude Cowork share a conversation, alongside Claude Design and Claude Docs. Unified Claude is available on Pro, Max, and Ultra plans, and on Team and Enterprise plans where **Chat and Cowork unified** is turned on.